**How do I stop people from attaching random directories in Claude Desktop on 3P?**

Set `allowedWorkspaceFolders` in the managed configuration for Claude Desktop on third-party (3P). It restricts which paths users may attach as workspace folders, the folders a session's agent works in. Give it a list of root paths as its value:

```json
["~/Documents/Claude", "/Volumes/Shared/Projects"]
```

With this value, users may attach only folders inside one of those two roots, so a subfolder of `/Volumes/Shared/Projects` is allowed and a folder elsewhere on disk is not. Keep in mind that the setting governs what users can attach. It doesn't limit local MCP servers, which run as the user.